A solo developer sells a chess-coaching app built on the Claude API. The account is a single organization with nothing above it, and the developer wants a script that copies its event history into a personal database. Which secret should that script hold?

This account is a standalone Claude Console organization, meaning one with no parent organization. It is not part of a Claude Enterprise tenant, and it uses Admin API keys to access the Compliance API.

The script sends `GET /v1/compliance/activities` to `https://api.anthropic.com`, passes the Admin API key in the `x-api-key` header, and sets `anthropic-version` to an available version such as `2026-10-21`. The key must carry the `read:compliance_activities` scope to read this Activity Feed. The content endpoints (chats, files, projects, project attachments, and sessions) serve Claude Enterprise data only, so they are not a source for this organization.